**Do I have to map out our entire infrastructure before Claude Code's auto mode is usable?**

No, you can build up `autoMode.environment`, the list of what the auto mode classifier trusts, in stages. Begin with the defaults plus your source control org and key internal services:

```json
{
  "autoMode": {
    "environment": [
      "$defaults",
      "Source control: github.example.com/acme-corp and all repos under it",
      "Key internal services: Jenkins at ci.example.com, Artifactory at artifacts.example.com"
    ]
  }
}
```

Trusted domains and cloud buckets come next. Everything else can wait, and you fill it in as the classifier blocks something and shows you what's missing. The `"$defaults"` string keeps the built-in entries while the list grows.